`workspace_id` is set in the federation token exchange when a Workload Identity Federation rule covers more than one Claude Platform workspace; it chooses the workspace that Messages API requests go through. A credential for more than one workspace makes the choice with the `anthropic-workspace-id` header. A Developer API key for a single workspace takes its workspace from the key's scope. When you offer Enterprise Frontier Safeguards (EFS), an incorrect choice can let a request succeed without EFS.